# How the tax-season-organizer skill builds a 1099 list

Anthropic's small-business plugin, kept in the `knowledge-work-plugins` repository on GitHub, contains a skill named `tax-season-organizer`. One of its two modes prepares year-end 1099 material under US federal tax rules for an owner's accountant. The skill instructs Claude to work in this order.

**1. Collect service payments.** Every connected source is queried for payments made during the tax year to individuals or businesses for services. Purchases of goods, refunds and internal transfers stay out. For the accounting ledger, the live connector comes first and a CSV export is the fallback. QuickBooks may hand back totals by category without naming payees, and when that happens the owner needs to export a Transaction List by Vendor.

**2. Total by payee.** Amounts from all sources are combined and summed for each person or business. Names that look like the same payee, such as "John Smith" and "John A. Smith", go to a human for review and are never merged automatically.

**3. Test against USD 600.** A payee who received USD 600 or more for services (a contractor, freelancer or consultant) is flagged for 1099-NEC. USD 600 or more in rent, attorney fees or prizes and awards is flagged for 1099-MISC. Payees between USD 400 and USD 599 receive a near-threshold alert, since the accountant may want to verify them.

**4. Check W-9s and deliver the package.** After noting whether each flagged payee has a W-9 on file, Claude assembles the package. The skill gives two parts the most weight. One is the action list of missing W-9s, which block filing ahead of the January 31 deadline. The other is the payment processor note, because a contractor paid solely through PayPal or Stripe may already be receiving a 1099-K.